**Q: Caching, streaming and thinking display are tested. Is lowering effort the logical next experiment for our Claude API agent?**

By the default order, there's a group in between. Second in line are the loop and output changes, which cover three levers: input tokens, the agent loop and output tokens. They change what the model sees or writes. Effort belongs to the third group, the tradeoffs, together with fast mode, model choice, turning thinking off and limits on the longest task, all of which exchange dollars, capability or answers for seconds. So look at what your agent reads, how it loops and how much it writes before touching effort. This order applies only when no request or workload profile sets a different one, and every group needs an eval.